A scheduled cleanup job has a Claude Managed Agents (beta) agent tidy a marketing team's asset library overnight. By morning nothing has moved, because one tool call is waiting for approval. The developer is tempted to approve everything automatically.

The job uses a dynamic workflow run, multi-piece work that the agent starts in its session. A tool call pauses for confirmation under the `always_ask` setting, or under `auto` when no determination was made. It waits indefinitely unless the client answers.

The loop that follows the run needs a branch that answers every `agent.tool_use`, `agent.mcp_tool_use` or `agent.custom_tool_use` event whose `evaluated_permission` is `ask`. When the job is unattended, as it is overnight, that branch should deny the call. It should never allow every call, since doing so would turn `always_ask` into always allow and remove the check that the setting provides.